Confining a Claude Tag credential to one Slack channel takes three steps from an admin. First, apply the credential to that channel and nowhere broader, such as the workspace or all of Slack. Second, keep the channel private, since access on a public channel reaches anyone who joins and can carry over to public code channels (channels dedicated to one piece of work) started from it. Third, check the channel's **Claude's access** table, which lists the access reaching the channel.